A developer running Claude Haiku 4.5 or Claude Opus 4.5 on Microsoft Foundry (hosted on Anthropic) can still get reasoning after a tool returns and before the next call, but only as a beta. The same holds on Claude Models on Google Cloud (Google managed). On these two platforms the Messages API lists interleaved thinking as beta for that pair of models, and it depends on extended thinking, which is deprecated.